Anthropic's dcf-model skill, in the anthropics/financial-services GitHub repository, requires three structural elements in each Bear, Base and Bull scenario block of a discounted cash flow model. The first is a section header row with merged cells, such as "BEAR CASE ASSUMPTIONS". The second is a column header row showing the projection years (FY2025E, FY2026E and so on). The third is the set of data rows holding assumption values. The skill marks the year row as mandatory, because users who lack it cannot tell which assumption value corresponds to which year.